**Two permission cards that answer the keyboard differently**

Wen, an operations assistant, asked Claude in Cowork to remove a weekly report job, pressed Enter on the confirmation, and saw nothing happen. Later, on a request to use a website, she pressed Tab and landed on the refusing button.

Both behaviors came from Claude Desktop v6.6395.0 (2026-11-17). The card where Claude asks to delete a scheduled task began warning that sessions the task started may be removed too, and Delete needs a click instead of Enter. Wen should read that warning, think about whether she needs the past sessions, and then click Delete.

The same release reordered Cowork's website permission cards. They show Deny first and the main Allow button last, so the first button that Tab reaches is Deny. To allow a site from the keyboard, Wen moves on to the last button.